Tomás wrote a Claude Code mod that rates commit messages against his team's style rules. The rules live in CLAUDE.md, yet the ratings ignore them completely. His mod calls `$.model.complete` with a text `prompt` and without the `tools` or `from` option, and such a request carries very little.

It uses the `model` that the mod passes. Its system prompt is a short attribution block, followed by the mod's `system` value if there is one. Its only message is one user message that holds the `prompt`. It includes no tools, and it leaves out CLAUDE.md and all other project context.

To get the rules in front of the model, Tomás has to send them himself, in `system` or in `prompt`:

```javascript
const r = await $.model.complete({
  model: 'haiku',
  prompt: RULES + '\n\n' + e.args,
})
```

Here `RULES` is his own string, and `e.args` is the text typed after his command.